**AI helped with parts of my manuscript, and I'm nervous about submitting. What do I need to do first, and if something the AI produced is wrong, is that on me?**

Yes, it is on you: you are responsible for the content, however it was made. Claude Academy's AI Fluency for Scientists course (beta) advises that, before you submit work that AI helped with, you read the AI policy of the journal or funder yourself. You then disclose what that policy asks for, and you put the disclosure in the place it asks for. Claude can help you find the policy and point to the relevant passages, but reading it remains your job.